**Provenance reason `not_captured`**

`not_captured` is a `provenance.reason` on `content_unavailable` messages, the empty-content records in Compliance API transcripts of sessions that Claude Enterprise users run on their machines. It means that no content is available for the turn. It does not prove that no record was stored. Content that Anthropic's data-handling policies withhold from the Compliance API is reported with this same reason, and so are individual turns that are unavailable for such reasons within an otherwise captured session.